# Troubleshooting: the agent has no working proxy in Claude Desktop on 3P

Claude Desktop on 3P resolves proxies differently for its parts. The app window follows the operating system's proxy settings, including a PAC (proxy auto-configuration) script, and evaluates PAC rules per request. The agent, which is the Claude Code engine behind sessions in the Claude and Code tabs, does not read OS settings. At session start the app asks the OS which proxy applies to the inference endpoint (your gateway URL or provider endpoint) and hands the agent that single proxy.

## Symptom: the app is proxied but the agent connects directly

Check what the OS or PAC script answered for the inference endpoint. There are three possible causes:

* The answer was `DIRECT`.
* The answer named only a SOCKS proxy.
* The answer allowed `DIRECT` alongside a proxy, and that proxy accepted no connection at the moment a local Code session started.

You can fix this in either of two ways. Change the PAC rule that matches the inference host, or pin a proxy with `egressProxyUrl` in managed configuration.

## Symptom: inference works, but web fetches or MCP connections fail in Code sessions

In Code sessions the agent makes its own web fetches and remote MCP connections, so they depend on the proxy decision made for the inference endpoint. There are two explanations. The proxy resolved for the inference endpoint may not carry traffic to those other hosts. Or the answer for the inference endpoint was `DIRECT`, which left the agent with no proxy.

To tell them apart, open `main.log` in the app's logs directory. A line such as `Resolved system proxy for Code sessions: http://proxy.example.com:8080` names the proxy that the agent was given.